**Q: Teardown order for Claude Managed Agents sandboxes on Kubernetes?**

Remove a `cma-sandboxes` install in four steps, so that the network policies confining the sandboxes outlive the last sandbox:

```sh
# 1. Stop the dispatcher, so it makes no new sandboxes:
kubectl -n cma scale deployment cma-dispatcher --replicas=0
# 2. Delete the warm pool and every sandbox claim, and on gke every sandbox:
kubectl -n cma delete sandboxwarmpool cma-sandbox
kubectl -n cma delete sandboxclaims --all
kubectl -n cma delete sandboxes --all          # gke only
#    Repeat this until it finds nothing:
kubectl -n cma get sandboxes,pods,pvc
# 3. Uninstall the release, which takes the network policies:
helm uninstall cma --namespace cma
# 4. Delete the namespace:
kubectl delete namespace cma
```

Step 2 lets the Agent Sandbox controller release the sandboxes and their volumes. It is done when the check prints `No resources found in cma namespace.`, and you should not begin step 3 before then. Helm skips the warm pool in step 3 because it is already gone. On `eks`, remove the release that created the RuntimeClass last.